**What `UnsupportedMCPValueError` signals, and its names in Go, Java and C#**

`UnsupportedMCPValueError` means that a client-side MCP helper in an Anthropic SDK received a Model Context Protocol (MCP) value the Claude API doesn't support. Triggers include an unsupported content type, an unsupported MIME type, or a resource link. Java and C# throw `AnthropicInvalidDataException` for this failure. Go calls it `UnsupportedValueError` and returns it as an error value, with nothing thrown. The resource-link case can be prevented by resolving the link with your MCP client before calling the conversion function.